**Keeping earlier permissions when an MCP server asks for a new scope**

An MCP server's scope challenge can list only what the current operation needs, such as `scope="files:write"`, because servers are not required to repeat scopes the client was already granted. So that those earlier permissions survive per-operation challenges (RFC 6750 Section 3.1), the client adds the challenged scopes to the set it requested before and authorizes with the combined result. The Model Context Protocol authorization specification (2026-07-28) describes this as computing the union of the two sets, in the "determine required scopes" step of step-up authorization.